`SKILL.md`, the main file of a Claude Code skill, should be kept lean. Its job is to describe what to do. Heavier material belongs in side files within the same skill folder: long explanations go into a file such as `reference.md`, and executable tooling goes into scripts such as `check.sh`. The side files supply the depth and the tools.